**Q: We resell Claude to our own customers out of a Google Cloud project. Is there an Enterprise Frontier Safeguards setup meant for us, and where would retained data live?**

Yes. Enterprise Frontier Safeguards (EFS) has a platform setup for Claude models on Google Cloud (Google managed). A platform is a company that serves Claude to its own customers, called end customers, from a Google Cloud project, which matches your situation. With EFS, retained prompts and responses are stored in a Cloud Storage bucket in your own project. Keep the release stage in mind when you plan: EFS is in beta. Google Cloud uses the label Preview for that stage, so the two words describe the same status.